**I thought `claude logs` and `claude attach` only took session IDs. Do I really have to look those up every time?**

Not on Claude Code v2.1.290 or later. Both commands accept part of a background session's name in place of its short ID:

```bash
claude logs "auth refactor"
```

One limit applies to `claude attach`: it opens a session by name only while that session's process is running. To restart a stopped session by attaching, pass the ID. You can find it in the output of `claude --bg` when the session starts, or as the session's directory name under `~/.claude/jobs/`. Background sessions belong to agent view, which is in research preview.